**Q: Batches are half price, so shouldn't I move every eval call over to them, including the quick check on pull requests?**

Not every call. Batch the requests that no one waits on, and use standard requests where someone does. The Batch API charges half the usual price for input and output tokens, but you collect its answers later, usually within the hour. In an eval pipeline built on the Python SDK, that splits the work this way:

- The full suite goes through `client.messages.batches.create(...)`, because nobody is waiting for it.
- The smoke eval, the small set of cases that runs on each pull request, stays on `client.messages.create(...)`, because a merge waits on it.

The smoke eval is the only eval run that stays on standard requests.